**Is there a way to text people and look at my call recordings from inside Claude?**

The Allo plugin covers that. It is listed on the Claude marketplace at claude.com/marketplace/plugins/allo, where the short description reads "Send SMS, pull transcripts, and manage CRM contacts." The longer description names three kinds of work that can be done directly from Claude: sending and receiving SMS text messages, pulling call transcripts and recordings, and managing contacts and deals in a CRM (customer relationship management system). Texting works in both directions, and the call material includes recordings as well as written transcripts. The listing page has an "Add to Claude" button for connecting Allo.